A freelancer builds a warehouse-inventory chatbot on Claude Fable 5.1 and tests it successfully with a personal key. Deployed under the client's organization, the identical request returns `400 invalid_request_error`. Dropping back to Claude Fable 5 gives the same error.

The request is probably fine, and the client's data-retention setting is the thing to check. Claude Fable 5.1 (`claude-fable-5-1`) is a Covered Model, which requires 30-day data retention. Organizations set to zero data retention (ZDR) get `400 invalid_request_error`, just as they do on Claude Fable 5, which is why the fallback failed too.

ZDR with Claude Fable 5.1 is allowed only if Anthropic expressly authorizes it. The client can call the model from an organization with 30-day retention or seek that authorization. Switching to Claude Fable 5.2 does not avoid the error, since it also requires 30-day retention.